**External Researcher Access Program**

The External Researcher Access Program is Anthropic's route for alignment researchers who are interested in accessing the Claude API for AI alignment research purposes. Its audience is defined by that purpose. Organizations that are interested in building with the Claude API in general follow a different path, which is creating a Claude Console account, with access subject to Anthropic's Commercial Terms of Service.